**Our team has a list of cost ideas for our Claude API app: caching, batching, a smaller model, lower effort. Does the sequence matter, or can we grab whichever is easiest?**

The sequence matters. Sort the list into two groups. Free wins lower what you pay without lowering output quality: prompt caching, trimming input tokens, tightening the agent loop, trimming output tokens and batch processing. Do those first, starting with caching. Tradeoffs exchange cost for intelligence: budgets, effort, model choice and multi-model architectures. Leave those for last, because each one changes what the model can do, and pushing one too far costs quality that the free wins never touch. On your list, caching and batching come before the smaller model and the lower effort.